A stuck case can hold a concurrency slot in a Claude eval indefinitely while its stream keeps emitting keepalives, and a timer that waits for silence never fires. Reclaiming the slot reliably takes a limit on the whole time the case has used, which also halts further retries. The original request may still be running afterward, as the limit cannot cancel it. This safeguard is the hard per-case wall-clock ceiling.